**Q: How do I start the pay analysis in Anthropic's HR plugin? Slash command only?**

The comp-analysis skill in the HR plugin (repository anthropics/knowledge-work-plugins) has a slash form:

```
/comp-analysis $ARGUMENTS
```

Its argument hint is `<role, level, or dataset>`, so what follows the command is a role, a level or a dataset. The slash command is not the only trigger that the skill lists. Its description also names plain phrases such as "what should we pay a [role]", "is this offer competitive" and "model this equity grant". Uploading comp data to find outliers and retention risks is listed as a trigger as well.